**Do I need a newer model to change tools mid-chat than to add instructions mid-chat?**

No. Mid-conversation tool changes and mid-conversation system messages run on one shared list of Claude models:

- Opus: `claude-opus-4-8`, `claude-opus-5`, `claude-opus-5-5`, `claude-opus-5-6`
- Sonnet: `claude-sonnet-5-5`, `claude-sonnet-5-6`
- Haiku: `claude-haiku-5-5`
- Fable: `claude-fable-5`, `claude-fable-5-1`, `claude-fable-5-2`
- Mythos: `claude-mythos-5`, `claude-mythos-5-1`, `claude-mythos-5-2`

The two features differ in release status. Mid-conversation system messages, which are `role: "system"` entries appended to `messages` in the Messages API, are stable. Mid-conversation tool changes, which offer or withdraw tools using `tool_addition` and `tool_removal` blocks, are in beta and require a beta header, either `inline-tools-2026-09-15` or `mid-conversation-tool-changes-2026-07-01` depending on platform.